**Q: Claude Code self-hosted environments give me the creator's identity both in plain env vars and in a signed token. When do I use which?**

Use the plain variables, such as `CLAUDE_RUNNER_ACCOUNT_EMAIL` and `CLAUDE_RUNNER_ACCOUNT_ID` in the orchestrator's `spawn-runner` hook, for orchestrator-side decisions like selecting a machine image. Use `CLAUDE_CODE_SESSION_ACCESS_TOKEN` when a downstream service needs independent cryptographic proof rather than trusting the runner's environment. The session presents it as a bearer header, and your service verifies it against Anthropic's JWKS keys:

```bash
curl -H "Authorization: Bearer $CLAUDE_CODE_SESSION_ACCESS_TOKEN"
```

By default, a session behind a self-hosted Agent Proxy gets a token that works only through the proxy, so register the runner directly if your services must verify tokens. Self-hosted environments are in public beta on Team and Enterprise plans.